**Getting `cmek_key_network_blocked`. It says "network," so Anthropic just can't connect to our KMS, right?**

Despite the name, that one is a refusal. The Claude Messages API has three errors about customer-managed encryption keys (CMEK), and they fall into two groups:

| Error | Meaning for the workspace |
| --- | --- |
| `cmek_key_disabled` | Your KMS refuses Anthropic. |
| `cmek_key_network_blocked` | Your KMS refuses Anthropic. |
| `cmek_key_unreachable` | Anthropic can't reach your KMS. |

Only `cmek_key_unreachable` says that Anthropic can't get through to your key management service (KMS). Alert on all three, alongside the `external_key.failed` and `external_key.recovered` events from organization webhooks (beta, Claude API), because those events might not arrive.